For a library or framework, the early reachability audit in the attack-surface-analysis skill of the Claude Security plugin for Claude Code treats the documented default posture as developer intent. Code that is early because the embedding application configures no boundary, such as authentication, is classified intended-early, and it is noted as such. Intended-early is the class for early reachability that counts as deliberate, as opposed to unintended-early, which comes from dispatch structure, missing or late guards, or ordering accidents.